**`claude-opus-5` at launch**

`claude-opus-5` is the ID of Claude Opus 5, released July 24, 2026, as a step-change improvement over Claude Opus 4.8. Its context window is 1M tokens, which is both the default and the maximum, and it can output up to 128k tokens. Thinking is on by default. The launch price was $5 / $25 USD per MTok (million tokens), matching Claude Opus 4.8. It was offered on the Claude API, Claude in Amazon Bedrock, Claude Platform on AWS, Claude Models on Google Cloud (Google managed), and Claude in Microsoft Foundry.